**Catching policy violations that API lists may miss**

An unapproved Slack channel with Claude turned on, or a guest policy set to `allow`, is the kind of finding an admin flags when company policy forbids it. API results alone are not enough to review everything, because the beta Claude Tag API for Claude Enterprise organizations omits some access and some channels from its lists. Looking in claude.ai for what was omitted, and then flagging forbidden settings and access, completes an audit of Claude Tag settings across every channel.